A fallback credit retry resends a refused Claude request to another model along with the refusal's credit token, which gets it billed at cache read prices. The feature is a beta on Claude Platform (`fallback-credit-2026-07-01`). Most of these retries redeem the token the first time. Some are rejected by the API with a 400 error, and the application should then send a simpler retry so that the user still receives an answer.